Members who belong to no group face one of two outcomes once an Enterprise organization uses group-based Claude Code settings. They may receive no server-managed settings at all, which is what happens when no configuration has been set for them. Or they may receive a configuration that the organization has set for ungrouped members, which is named Everyone else.